**Is there a Claude plugin that can look at my RPG Maker game and tell me what's wrong with it, without changing my files?**

Yes. RPG Maker Helper by oasis-b, listed in the Claude marketplace, lets Claude explain an RPG Maker MV or MZ project and find its bugs. It covers events, switches, items, maps and plugins, and it describes them in the words of the RPG Maker editor. The plugin is read only, so it examines and explains the project rather than editing it. The engine versions that its listing names are MV and MZ.